Three regional offices of a catering company reach Claude in three ways: Amazon Bedrock, Claude Platform on AWS and Microsoft Foundry (hosted on Azure). One developer maintains a TypeScript agent that enters orders in an old desktop kitchen-planning program, and he wants to test it against a single Claude Opus model.

His agent relies on the computer toolset, part of the browser and computer use SDK toolsets, which lets Claude see desktop screenshots and use the mouse and keyboard. Claude Opus 5.5, Claude Opus 5 and Claude Opus 4.8 support the toolsets, in beta through the Messages API, on every platform that offers them. That covers all three offices, plus the Claude API, both Claude Models on Google Cloud offerings and Microsoft Foundry (hosted on Anthropic).

He can standardize on any of the three. Claude Opus 5.6 wouldn't cover two offices, since Bedrock and Azure-hosted Foundry don't list it.